Before recommending a research tool to her firm, a law librarian wants to know what kinds of authority its answers rest on. Court opinions alone would not be enough for the regulatory group, which also relies on agency materials, commentary and recent developments.

The tool in question is the CoCounsel Legal plugin, which lets CoCounsel Legal subscribers run Westlaw Deep Research inside Claude. Its Deep Research reports cite case law, statutes, regulations, administrative materials, Practical Law, secondary sources and current awareness content. The current awareness content includes JD Supra.

That list also marks out when the plugin is useful: it is meant for questions that can be answered from those materials. The librarian can tell the regulatory group that regulations and administrative materials are cited alongside cases, and that citations link to Westlaw and Practical Law sources.